Finding the financial year end of a Zoho Books organisation takes one step of arithmetic, because the ledger reports the starting month. Anthropic's Small Business plugin describes `fiscal_year_start_month` in its currency and locale rule as a month index counted from zero, with `0` meaning January, and takes the last day of the preceding month as the year end. By that count, `6` is July and the year closes on 30 June. The field arrives alongside `country_code` and `currency_code` from the call `get_organization`.